**A build-status page that hands off to Claude**

Kwame maintains an internal web page showing failed builds. When a test breaks, engineers away from their desks open Claude on their phones, pick the repository, pick the branch, and type the same request. He wants one link that fills in all three.

The Claude mobile apps for iOS and Android accept a new-session link with parameters. This example has the shape he needs:

```
claude://code/new?q=Fix%20the%20failing%20test&repo=anthropics%2Fclaude-code&branch=main
```

It opens the composer for a new Claude Code session with the text "Fix the failing test," the GitHub repository `anthropics/claude-code`, and the branch `main`. Kwame substitutes his own repository and branch, keeping the values URL-encoded.

Each engineer needs Claude Code access. The `repo` value is ignored for anyone whose connected GitHub account doesn't include that repository.